After four client meetings in a row, Hye-jin has to work out what comes next for each household and get ready for tomorrow's appointments. Two connectors in Anthropic's Claude for Financial Advisors bring this kind of client information to Claude. Jump, an AI platform for financial professionals, gives Claude client context in the form of meetings, documents and tasks. It also supplies Jump-built skills that prepare next steps for the advisor's review, so Hye-jin would look over the prepared steps herself. Nevis, an AI platform for wealth management, draws on client information from meetings, documents and communications to support meeting prep and follow-up in Claude. An advisor whose client information is held in Nevis can use its connector for both today's follow-up and tomorrow's preparation.